A release engineer installed a sandbox on a Windows build machine months ago. She wonders whether the network block is tested each time, or merely assumed to be in place.

In Anthropic Sandbox Runtime (srt), whose Windows support is alpha, `initialize()` tests it every session. It runs connects as the `srt-sandbox` account, both with the account's own token and under copies of that token with the integrity level lowered. Each lowered copy is tried on a socket created before the token is assumed and on one created after. If any of these connects gets out, `initialize()` refuses to start.

The connects are made under the token that a sandboxed command gets. Where that token does not let a lowered copy be assumed, the attempt is reported as not made, which is the `lowered-integrity-unprobed` residual. It does not count as a failure.